# Three Backward-Looking Calls in LSEG's `/research-equity`, Compared

The `/research-equity` command belongs to the partner-built LSEG Financial Analytics Plugin in Anthropic's `anthropics/financial-services` repository. Three of its tool calls look at a company's past, and each covers a different span of time.

| Tool | Span | What the command takes from it |
|---|---|---|
| `qa_company_fundamentals` | Last 3-5 fiscal years | Revenue growth, margin trends, leverage, earnings trajectory |
| `qa_historical_equity_price` | 1Y (one year) of history | YTD return, 1Y return, 52-week range, beta |
| `tscc_historical_pricing_summaries` | `tenor: "3M"` at `interval: "P1D"` | Daily OHLCV, volume trends, recent momentum |

The longest view concerns the business. From `qa_company_fundamentals`, Claude extracts how revenue has grown, how margins have moved, how leveraged the company is and where earnings have been heading across three to five fiscal years.

Share price performance is the subject of the middle view. Here the instruction is to compute figures from a year of history returned by `qa_historical_equity_price`: the year-to-date (YTD) return, the one-year return, the 52-week range and beta, a measure of a stock's sensitivity to market moves.

The shortest view supplies detail on recent price action. The command specifies two parameters for `tscc_historical_pricing_summaries`:

```
interval: "P1D"
tenor: "3M"
```

These settings request daily data over three months. Claude extracts OHLCV, which stands for open, high, low, close and volume, together with volume trends and recent momentum.

In the seven-step workflow these calls are steps 3, 4 and 5, so they run from the longest span to the shortest.